Getting a Mac app from no session to a clean exit with the Zoom Video SDK takes five stages. It begins on the backend, which issues a short-lived Video SDK token. The macOS app then initializes the SDK along with its event/delegate bridge, and next joins the session and turns on media controls. Fourth, participant and media events are mapped to desktop windows and views. Last, the app deals safely with leave, shutdown and resource cleanup. This sequence is the primary implementation path given by the macOS Video SDK skill of the Zoom plugin for Claude, a partner-built plugin in anthropics/knowledge-work-plugins.